A mobile game studio expects its player base to grow sharply after a launch, and support volume with it. The engineer who maintains the studio's Claude-based ticket classifier must connect it to the help desk and cares most about how well the connection scales.

Of the two ways to integrate Claude ticket routing, push-based is the more web-scalable. Push-based means that the support ticket system sends a webhook event to the routing service, and the service then classifies the ticket's intent through the Claude API and routes it. The alternative, pull-based, has the studio's code fetch the latest tickets on a schedule. That is easier to implement but less web-scalable.

Since scale is her priority, she confirms that the help desk's APIs can send webhook events, wraps the classifier in a service, and exposes a public endpoint for it.